When a hardware store's paint-matching assistant was approved to "use Claude through AWS," its developer found two routes and treated them as interchangeable in his notes on data storage. For retention they differ, because a different company processes the data on each.

Claude Platform on AWS follows the same data retention policy as Anthropic's first-party Claude API, with Anthropic as the data processor. Zero data retention (ZDR), which stops prompts and responses from being stored at rest after the response is returned except where needed to comply with law or combat misuse, is available on request through the Anthropic account representative. HIPAA readiness, the arrangement for organizations handling protected health information, is available too, with its own requirements for that platform.

Amazon Bedrock has the cloud provider as data processor. If he picks Bedrock, his notes should cite Bedrock's data retention and compliance policies for the equivalent controls.